The `search_codes` tool in Claude's ICD-10 connector finds procedures by anatomical terms and root operations, such as "appendix" and "resection". The reason is that ICD-10-PCS, the inpatient procedure code set, uses standardized terminology rather than common procedure names. Laparoscopic procedures fall under "percutaneous endoscopic", so a laparoscopic appendectomy is found by searching for "appendix" and "percutaneous endoscopic".